An orchestra's operations developer serializes a blank form field as `null`, expecting it to mean "no edit". After one save, Claude has no add-ons configured for the touring channel.

In the Claude Tag API (beta, Claude Enterprise organizations only), Update Bundle Plugins sets the plugins of a Bundle, the instructions and access attached to Slack channels or workspaces. It treats `null` as a request to clear, exactly like this body:

```json
{"plugin_ids": []}
```

Only omitting `plugin_ids` leaves the plugins alone. A list of IDs replaces the whole list, with duplicates ignored, so any plugin missing from it is removed, and a removed plugin can't always be added back.

The form should drop the field when blank. For a deliberate reset, the empty list is `[]`, `[]string{}` in Go, `List.of()` in Java, or `--plugin-id '[]'` in the CLI.